An operations lead at a consultancy keeps an inventory of everything staff connect to Claude. A colleague wants LinkedIn results and post ideas in chat, so he needs to record exactly which tools the Taplio plugin adds beyond drafting and media.

The Taplio plugin for Claude lists 19 tools in total. Eight are draft tools and five are media tools. The remaining six are:

- `get_analytics_overview`
- `get_post_analytics`
- `get_post`
- `list_posts`
- `get_me`
- `search_inspiration`

Two of the six have analytics in their names and two more refer to posts. Taplio says Claude reads analytics back as plain answers, and that inspiration comes from its database of 5M+ viral posts. His inventory entry should also note the prerequisite: a Taplio account on a plan that includes API access, with LinkedIn connected.